**`get_page_text`**

`get_page_text` is an action in the browser toolset of the Claude platform's beta Messages API. It returns the page's visible text content as plain text and prioritizes article content. The action is suited to articles, documentation and other text-heavy pages. Its input type is `BetaBrowserGetPageTextInput`, whose optional `tab_id` defaults to the active tab.